**Q: I'm new to Claude plugins and I'm looking at Tray.ai. Which tools does its marketplace page list, and what are the exact names?**

The Tray.ai listing in the Claude marketplace on claude.com names two tools under its "Tools" heading:

```
ct_log_activity_df0b4e00
ct_log_activity_write_c959ec6c
```

Both names start with `ct_log_activity`, so they are easy to confuse. The first continues with the suffix `df0b4e00`. The second adds `write` before its own suffix, `c959ec6c`. The listing gives these two names with no description of either tool. The count of two tools is separate from the 700+ connectors that the listing says Tray.ai has. Tray.ai is the plugin that connects Claude to your applications for building and automating workflows.